**Q: Local MCP server over streamable HTTP. Fine to bind to `0.0.0.0`?**

No. For streamable HTTP servers that run locally, the best practices reference in Anthropic's mcp-builder skill (anthropics/skills repository) recommends binding to `127.0.0.1` rather than `0.0.0.0`. That advice appears under the heading of DNS rebinding protection, along with two other measures: enable DNS rebinding protection, and validate the `Origin` header on all incoming connections. All three recommendations are scoped to one situation, an MCP server that uses the streamable HTTP transport and runs locally. Streamable HTTP is the transport that carries bidirectional communication over HTTP and supports multiple simultaneous clients.